The basic approach of the Claude Cookbook recipe "Building a moderation filter with Claude" (published March 3, 2024) has three parts. First, the prompt describes the categories to filter for, for example "ALLOW" and "BLOCK". Second, it gives detailed descriptions or examples of the kinds of content that fall into each category. Third, the user-generated text is inserted as part of the same prompt, and Claude is asked to categorize it according to those guidelines.